A podcast show-notes assistant builds every request from one template. For follow-up turns in a conversation that the server holds, the developer blanks out the instructions and tool list by setting them to `null`, and each follow-up comes back as a 400.

In message threads, a beta feature of Claude's Messages API, a follow-up is a continue request. It carries only the messages since the previous response and points to that response's `id`. The `system` and `tools` keys have to be absent altogether: sending either one is a 400, even as `null`. The fix is to remove both keys before serializing.

```json
"messages": [{"role": "user", "content": "Add timestamps to the outline."}],
"thread": {"type": "continue", "previous_message_id": "<previous response id>"}
```

The beta header `message-threads-2026-08-12` goes on this request too, as on every request of the thread.